**A teammate told me that archiving a memory store in Claude's API is done through the delete endpoint. Is that how it works?**

No, deleting and archiving are two distinct operations in the Claude Memory Stores beta API, each with its own endpoint and HTTP method. Delete a Memory Store uses the DELETE method on the store's path. Archive a Memory Store uses POST on that path with `/archive` added to the end:

```
DELETE /v1/memory_stores/{memory_store_id}
POST   /v1/memory_stores/{memory_store_id}/archive
```

In both, `{memory_store_id}` identifies the store being acted on. To archive a store, send the POST request with the `/archive` suffix; the DELETE request is the one for deleting it.